**Turned on risk detection in self-hosted Claude Managed Agents. High-risk rows are showing up, but no agent has been stopped. Bug?**

Most likely **Auto-pause** is still off. Automatic pause is a separate setting, and enabling risk detection doesn't switch it on. Go to the **Risk detection** page in the console, click **More actions**, turn on **Auto-pause**, and confirm.

Be sure that you want the effects. A pause stops all of the agent's running sessions, blocks new sessions, and ends the sandboxes of all its sessions. Those sandboxes stay gone after an administrator resumes the agent from its page.